Adding `-J` to curl was supposed to preserve attachment names in a translation bureau's job-intake script, yet the names from claude.ai chats never reach the disk. File downloads from the Claude Compliance API (Claude Enterprise only) send the name in the `filename*` form of `Content-Disposition`, which curl's `--remote-header-name` (`-J`) option doesn't read.

On the command line, set the name with `--output`. A script can use the `filename` field from the chat messages or Get file metadata response, or decode `filename*`. Whichever route supplies it, the name is untrusted as an output path. Keep only the base name, allow only characters that are safe on the filesystem, and refuse names beginning with `-` or `.`. A Python example:

```python
import re

def safe_name(name: str) -> str:
    base = name.replace("\\", "/").split("/")[-1]
    if base.startswith(("-", ".")) or not re.fullmatch(r"[A-Za-z0-9._-]+", base):
        raise ValueError("unsafe file name")
    return base
```